# Decision tree: whose activity must the pipeline see?

An audit pipeline that only reads the Activity Feed of the Claude Compliance API needs one scope, `read:compliance_activities`. The open question is which credential carries it. A Claude Enterprise tenant has one parent organization, and the workload organizations beneath it are its linked organizations.

**Branch 1: the parent and every linked organization.**
Use a Compliance Access Key that covers the parent organization. With the activities scope, that one key returns events for the parent and for all linked organizations. Such a key is created under Centralized Management at admin.claude.com, not on the claude.ai settings page.

**Branch 2: one organization in a Claude Enterprise tenant.**
A single-organization Compliance Access Key fits, and it reaches that organization and no other. The organization's primary owner or an organization owner creates it in claude.ai, on the **API** page under **Organization settings**.

- *The page is missing, or compliance scopes cannot be selected:* there are two possible causes. The signed-in role may be unable to create these keys, or the Compliance API may not be enabled for the organization.

**Branch 3: a standalone Claude Console organization on the Claude API.**
Compliance Access Keys are not available here. An organization admin creates a Console Admin API key while the Compliance API is on, and that key reads the Activity Feed. It also reaches Safety Cases and Safety Notices when it was created while the Safety Cases API was available to the organization. For an endpoint that needs any other scope, such as chats or files, the response is 403 Forbidden.

Settle the choice between branches 1 and 2 before creating anything, because the organizations that a Compliance Access Key covers are fixed when the key is made.